`--proxy-authorization-command` and `--proxy-authorization-file` set the source of the header value that a Claude Code self-hosted runner uses with an authenticating egress proxy. If that source fails, times out after 30 seconds, or yields an empty value, the runner answers the connection with `502 Bad Gateway` and logs the reason. The command's stderr is redacted in that log, and the header value is never logged. Self-hosted environments, which run cloud sessions on runners inside your network, are in public beta on Team and Enterprise plans.